Members who use the Claude Science plugin inside chat or Cowork may have those tokens recorded as `chat`, `cowork` or `chat_cowork_unified` (the label for Chat and Cowork unified) when a Claude Enterprise report is grouped by product. Claude Science itself has its own label, `science`. Both points hold for the `product` field of the legacy `GET /v1/organizations/analytics/user_usage_report` endpoint, which requires the `read:analytics` scope.